**Limiting or opening the inference geos of a Workspace**

A Claude API Workspace can permit a specific list of inference geos or allow all of them. To permit specific ones, supply an array whose members are `"global"`, `"us"` or both. To allow every geo, supply `"unrestricted"` as a plain string, not as an array member. Either form is the value of `allowed_inference_geos`, which sits inside the `data_residency` object of the beta Update Workspace method, `POST /v1/organizations/workspaces/{workspace_id}`.

```json
{
  "data_residency": {
    "allowed_inference_geos": "unrestricted"
  }
}
```